# How to Prepare a Personal Learning Context Document

A personal learning context document is a reusable record of your learning context and goals, written to guide your future collaborations with AI. The AI Fluency for Students course on Claude Academy has learners create one, beginning with a self-reflection that takes about 5 minutes and happens before engaging with AI. The reflection covers three areas.

**Step 1: Set out your academic context.**
- What you are studying and at what level, including major, year and specific courses
- Your strongest and weakest subject areas
- The types of assignments you typically work on
- Your academic goals for this term and beyond

**Step 2: Describe your learning style and challenges.**
- How you learn best, such as visually, verbally or hands-on
- The aspects of learning you find most challenging
- Where you typically need the most help or support
- What motivates you to learn and to persist through difficulties

**Step 3: Record your AI experience and goals.**
- The experience you already have with AI tools
- Your concerns about using AI in your studies
- What you hope AI can help you achieve academically
- The boundaries you want to set for AI use in your learning

**Before you share anything:** always be careful when giving information to an AI or to any computer system. Protect your own privacy and the privacy of other people.

Afterwards, consider two reflection questions: what surprised you about articulating your learning needs, and how having this context might improve your AI interactions.